**Q: Claude for Government admin here. Where do I see which hosts Claude is allowed to reach? I need the list for the older-servers checks.**

Open the admin portal and go to **Settings > Config > Sessions and access > Allowed network hosts**. That is the list of allowed hosts in Claude for Government, and the servers on it are ones to check before the security change announced by the Claude Desktop notice "Claude may stop connecting to some older servers". Don't assume that a single view is complete, because **Allowed network hosts** can differ by organization and by directory group. Alongside that list, also check the servers that your plugins' command-line tools connect to.